A passing result on Sonnet does not settle how a Skill will perform on Haiku or Opus, because the effectiveness of a Skill differs from one Claude model to another. For this reason, the enterprise evaluation requirements for Agent Skills include testing across models. The set to test is whichever of Haiku, Sonnet, and Opus the organization actually uses.